The Claude Code Migration Kit's dependency-map prompt treats any confirmed discrepancy as a bug in the script, not in the map. The script is fixed so that it handles the pattern behind the error rather than just the files that were caught. The whole map is then regenerated and resampled with fresh reviewers and fresh files. A round counts as clean only when both reviewers come back empty in both directions, with no missed edges and no invented ones.